**`previous_message_not_found`: three typical causes**

`previous_message_not_found` is a result of cache diagnostics, the opt-in Claude API feature that compares consecutive requests server-side on platforms that have it. The result says that no comparison took place. Typically the previous request omitted the `diagnostics` object, ran in a different workspace, or is too old. A second result, `unavailable`, likewise means that nothing was compared. Neither one identifies a divergence in the model, system prompt, tools or message history, so neither explains a prompt-cache miss.